Setting up a payment that repeats monthly is one of the uses given for Versine, the Claude marketplace plugin for money with friends, and its tool list has six entries about scheduling. They are `schedule_settle_up` and `schedule_request`, the listing tools `list_scheduled_settle_ups` and `list_request_schedules`, and finally `pause_scheduled_settle_up` and `stop_request_schedule`.